**Actionable content first: a rule for Claude output shapes**

"Put what the user acts on first" is a rule for designing an output shape, the answer format that a developer specifies in a Claude API prompt to reduce latency. The rule places the item that the user needs at the start of the response and supporting material after it. Claude produces output one token at a time, so the opening tokens exist before the rest, and this order makes them useful right away. As with any change to the shape, confirm on an eval that the content the task needs is still present.